An engineering director is preparing a quarterly review and wants to know which numbers would show whether the team's work on choosing between design options is getting any faster.

Anthropic's Claude for Manufacturing plugin names two metrics for its trade-study-report skill: design decisions per quarter and design cycle time. The skill turns a filled-in matrix of criteria, weights, options and scores into a ranked comparison and a decision memo. By the skill's own account, an engineer runs the simulations and then loses a day or more turning results into a document, and the skill does that assembly. It recommends and does not decide, so an engineer still reviews, signs and defends each memo. The director can track the count of decisions each quarter alongside design cycle time.